A network troubleshooting assistant runs on Claude Fable 5.2 (`claude-fable-5-2`). Its Java developer has sketched a loop that spots a refused request and resends it to a second model, and she would rather not maintain it.

Server-side refusal fallbacks, an opt-in beta feature of the Claude API, cover this job. In the Claude Java SDK, two calls on the beta `MessageCreateParams.builder()` turn them on:

```java
import com.anthropic.models.beta.AnthropicBeta;
import com.anthropic.models.beta.messages.MessageCreateParams;

MessageCreateParams params = MessageCreateParams.builder()
    .model("claude-fable-5-2")
    .maxTokens(16000L)
    .fallbacksDefault()
    .addBeta(AnthropicBeta.SERVER_SIDE_FALLBACK_2026_07_01)
    .addUserMessage("Why is this subnet unreachable?")
    .build();
```

If she wants to name the fallback models herself, she uses this call instead of `.fallbacksDefault()` and keeps the beta flag:

```java
.fallbacksOfFallbackParams(List.of(
    BetaFallbackParam.builder().model(Model.CLAUDE_OPUS_4_8).build()))
```

The request goes out through `client.beta().messages()`.